**Changing the starting effort of the default model**

In Claude Desktop on 3P (third-party), the default model normally begins at the effort level Anthropic recommends. That model is whichever comes first in `inferenceModels`, or first in the picker if no such list is configured. An administrator who wants it to begin at another level chooses among `low`, `medium`, `high`, `xhigh`, and `max` and puts the choice in `defaultModelEffort` ("Default model effort"). This managed-configuration key is an enum and has been supported since version 2.110.0.

```json
{
  "inferenceModels": ["claude-sonnet-5", "claude-opus-4-8"],
  "defaultModelEffort": "high"
}
```

Here the setting applies to `claude-sonnet-5`, the first entry.